An auction house's lot-description agent is about to start resizing photos on in-house hardware. Its developer, working in Python, has drafted a second code path for starting sessions, expecting that jobs on local machines need a different kind of request.

One path is enough. In Claude Managed Agents, the developer first creates a self-hosted environment, where tools execute on infrastructure that the auction house controls. The call sits in the Python SDK's beta namespace:

```python
import anthropic

client = anthropic.Anthropic()

environment = client.beta.environments.create(
    name="self-hosted", config={"type": "self_hosted"}
)
```

The new environment has an ID of the form `env_...`. Sessions reference it with `environment_id=env_...`, exactly as they would a cloud environment in which Anthropic runs the container. Two setup steps remain: generating an environment key on the environment's page in the Console, and running a worker with `EnvironmentWorker.run()` or `ant beta:worker poll`.